A label such as "Chrome on macOS" in Claude's list of logins tells the user two things about a session: the browser is Chrome and the operating system is macOS. Claude pairs the browser and operating system this way for every entry under Active sessions in Settings > Account, and the field that holds the pair is called "Device and browser."